Members of a Claude Enterprise organization can converse with Covered Models such as Claude Fable 5 under Anthropic's Business Associate Agreement (BAA) without anyone adjusting retention settings. Covered Models need 30-day data retention, and the conversational product already runs on standard retention. The prerequisites are a signed BAA and HIPAA readiness activated on the plan. With those in place, Chat on the HIPAA-ready Enterprise plan counts as an Eligible Service under the BAA.